Each morning Ingrid, a platform engineer at a publishing house, logs in to a server and relaunches by hand the process that picks up her team's Claude Code cloud sessions. She has considered a shell loop that relaunches it instantly.

The process is a runner for a Claude Code self-hosted environment, a public beta on Team and Enterprise plans that executes cloud sessions on the organization's infrastructure. Runners can exit on their own: by design when no session is left running, or after losing contact with Anthropic for a while.

For production, the runner belongs under an orchestrator with two behaviors. It restarts the runner on exit, and it waits longer between restarts when the runner keeps exiting right after it starts. Ingrid's instant loop would lack the second. The Claude Code "Deploy to production" guide covers running the fleet under Kubernetes or Compose.